Before picking a beta header for discounted refusal retries on Google Cloud, find out who manages the Claude offering. If Google manages it, fallback credit (a Messages API beta) lists just `fallback-credit-2026-06-01` and `fallback-credit-2026-07-01`. If Anthropic manages it, those two work, and so do `server-side-fallback-2026-06-01` and `server-side-fallback-2026-07-01`. The wider set of four belongs to Claude Models on Google Cloud (Anthropic managed), and the pair belongs to Claude Models on Google Cloud (Google managed).